Suspected misuse in a constrained product approved through Anthropic's Cyber Verification Program can cost the whole Program Offering its Program Model access if requests are not labeled by customer, because Anthropic may then need to suspend the entire offering rather than one End Customer. The provider acknowledges this risk under the Anthropic Cyber Defender Program Requirements. Those requirements oblige Constrained Offerings to send, with every Program Model request, a unique identifier for the relevant Approved End Customer.